Logs at an OTLP endpoint can show a `415` response followed at once by a second request holding identical spans in uncompressed form. That pattern is the Claude API reacting to a rejected compressed OpenTelemetry delivery, and `400`, `406` and `422` produce it as well. For roughly a day afterward, traffic to the same destination usually stays uncompressed. The first request in such a pair is recognizable by its gzip body and the header `Content-Encoding: gzip`.